**Schema design for the `model` column**

*I'm loading Claude Enterprise Analytics API cost reports, grouped by `model`, into a warehouse table. I assumed every charge comes from some model, so I planned a NOT NULL column. Any objections?*

Make it nullable. Some usage and cost isn't attributed to any model, with code execution and some flat fees as examples, and those rows carry `model: null`. They can carry `context_window: null` as well, so allow nulls there too. Before November 1, 2026 (UTC), some of these rows hold the string `"no-model"` in place of null. Both mean the same thing, so fold them together on load, for usage reports as well as cost reports:

```python
if model == "no-model":
    model = None
```